Marisol runs a small agency and keeps her client relationships in Cloze. She wonders whether there is a way to reach that information from Claude, and whether she could do more than look at it.

The relevant entry is Cloze MCP, a listing in the Claude Marketplace described as "Cloze Relationship Management." According to the listing, the Cloze MCP Server lets users securely access their Cloze data and take action on it. That claim covers both halves of her question: getting at the data and doing something with it.

To set it up, Marisol opens the listing at https://claude.com/marketplace/plugins/cloze and selects "Add to Claude," which opens in a new tab. The same page names the tools that the server provides, so she can check them against her own needs.